Cost is the Claude Console page for tracking what an organization spends on the Claude API, and its address is `platform.claude.com/spending/cost`. Two factors largely determine the monthly total: the model that the application uses and how frequently the application runs. A developer building on the monthly API credits included with a Claude Max, Ultra, or Team plan can follow spend on this page and compare it with Claude API pricing.